`prompts/{PROJECT_NAME}/` is the directory that a new project gets in Anthropic's Long-Horizon Coding Agent Demo, the archived repository anthropics/riv2025-long-horizon-coding-agent-demo built for AWS re:Invent 2025. One file inside it is required: `BUILD_PLAN.md`, the full project specification. Two are optional: `EXAMPLE_TEST.txt`, an example test for the agent to follow, and `DEBUGGING_GUIDE.md`, which holds project-specific debugging tips. For a project called `myapp`, the layout is:

```
prompts/
  myapp/
    BUILD_PLAN.md         # Required: full project specification
    EXAMPLE_TEST.txt      # Optional: example test for the agent to follow
    DEBUGGING_GUIDE.md    # Optional: project-specific debugging tips
```